Rescuing files from a session volume has a deadline when you clear a full disk in self-hosted Claude Managed Agents on Docker Compose: `docker volume rm <volume-name>` deletes them for good. The container route is closed, since copies made that way fail with no space left. The backup is optional, and on Linux it bypasses the container by archiving the volume's mount point onto a different disk with `tar`:

```bash
(umask 077 && sudo tar \
  -C "$(docker volume inspect -f '{{.Mountpoint}}' <volume-name>)" \
  -cf - . > <file-on-another-disk>)
```